**Q: My understanding is that Zoom Contact Center lets you give inbox access either to queues or to individual users, through separate endpoints. Have I got that right?**

You have. The Zoom Contact Center API offers two parallel sub-paths under an inbox, and each takes GET to see the current assignments, POST to assign access and DELETE to take it away.

Queue access is handled at `/contact_center/inboxes/{inboxId}/queues`, where GET is `listInboxQueues`, POST is `assignInboxQueues` and DELETE is `unassignInboxQueues`.

User access is handled at `/contact_center/inboxes/{inboxId}/users`, where GET is `listInboxUsers`, POST is `assignInboxUsers` and DELETE is `unassignInboxUsers`.

All six operations belong to the Inboxes tag and use the base URL `https://api.zoom.us/v2`.